`read_mode` is the field in `GET /v1/compliance/apps/code/artifacts` results (Claude Compliance API) that states who can view an Artifact. Its values are `owner` (only its owner), `users` (a named set of users), `org` (every member of its organization) and `public` (anyone on the internet). Folder changes, such as sharing or unsharing a folder or moving an Artifact or folder, can alter `read_mode` without altering `updated_at`. To see the current value, omit the time filter.